**Jackie Bow on Anthropic's threat detection platform**

Jackie Bow, technical lead for Anthropic's Detection Platform Engineering team, described in an article dated May 12, 2026 how Anthropic's cybersecurity team built a threat detection platform with Claude Code. Bow explained that her team used Claude Code to build tools that automate alert triage and accelerate investigations. The piece is titled "How Anthropic's cybersecurity team built a threat detection platform with Claude Code."